The Zoom Plugin's Team Chat API Selection Guide names one cause behind most Zoom Team Chat implementation issues: mixing user-type authentication with bot-type endpoints, or the opposite. User-type authentication means User OAuth, which belongs with the Team Chat API's `/v2/chat/users/...` endpoints. Bot-type authentication means Client Credentials, which belongs with the Chatbot API's `/v2/im/chat/messages` endpoint. Crossing the two is the mistake the guide warns about.